A freelance developer is reviewing an interview-recording bot he built earlier. It joins Zoom calls hosted by other companies using only its JWT signature, the token made from SDK credentials that every Meeting SDK join needs. He wants to know whether that is enough.

The bot-authentication reference in the partner-built Zoom plugin for Claude gives a cutoff date for external meetings:

| Date | External meeting requirement |
|---|---|
| Before Feb 23, 2026 | ZAK or OBF (optional) |
| After Feb 23, 2026 | ZAK or OBF required |

A ZAK (Zoom Access Key) token authenticates the bot as a Zoom user. An OBF (On-Behalf-Of) token ties the bot to a specific user present in the meeting. Starting February 23, 2026, his bot must send one of the two in addition to the signature when joining an external meeting.